A `3xx` status from an OTLP endpoint appears as "Redirect (status 3xx)" on a Claude API OpenTelemetry destination. It says that the endpoint redirected the span delivery, and the API never follows redirects. Replace the destination's URL with the address the endpoint redirects to. Because a `3xx` redirect also makes the API disable the destination, check the fix with **Send test** and then click **Enable** in the Console.